The `trigger` value of the Claude API's `compact_20260112` context edit (beta `compact-2026-01-12`) decides when compaction begins. Until context passes that value, it grows just as it would with no context management. The research-agent example in the Claude Cookbook (published March 20, 2026) showed this with the following setting:

```python
"trigger": {"type": "input_tokens", "value": 180_000}
```

The agent's first batch of file reads came to about 165K tokens, stayed under the trigger and was left uncompacted. Compaction fired when the second batch pushed context past 180,000 tokens, and a summary replaced the earlier turns.